Invoices at a plumbing-supply wholesaler get keyed into a decades-old desktop program by an agent built on Claude Opus 4.7. The agent operates the screen, works within a budget for each task, and checks odd cases with a second model. The developer is holding back an upgrade until she knows that none of those pieces will go missing.

Claude Opus 4.8 (`claude-opus-4-8`) launched on May 28, 2026, with the same set of tools and platform features as Claude Opus 4.7. The three features her agent relies on were each named as supporting the new model that day:

- Computer use, which drives the desktop program
- Task budgets
- The advisor tool, which consults an advisor model

Feature support therefore gave her no reason to stay on Claude Opus 4.7.